A `null` in `workspace_id`, `api_key_id`, `service_tier`, `actor`, `agent_id` or `session_id` is expected in a Claude usage row grouped only by `model`, since ungrouped dimensions in the `group` object are `null`. The row's period is given by `starting_at` and `ending_at`. Its counts are under `usage`: `requests`, `total_tokens`, `output_tokens`, `uncached_input_tokens`, `cache_read_input_tokens`, `server_tool_use.web_search_requests`, and `cache_creation` with `ephemeral_5m_input_tokens` and `ephemeral_1h_input_tokens`. Rows of this shape come from `GET /v1/organizations/analytics/usage` in the Usage and Cost Analytics API (beta).